Two developers told Aiko, their team lead, that Claude Code stopped commands while in auto mode. She wants to know whether the commands were judged unsafe or whether no judgment came back at all.

Her OpenTelemetry logs from v2.1.310 hold `claude_code.safety_event` records, whose `category` answers this. `"auto_mode_block"` means the auto mode classifier blocked the call. Its detail attribute, `classifier_category`, names the built-in rule, such as `"data_exfiltration"`. It appears only with `OTEL_LOG_TOOL_DETAILS=1` and when the classifier gave exactly one name that Claude Code recognizes. `"auto_mode_no_verdict"` means there was no usable classifier verdict, such as after a failed request, and the detail is in `reason_code`.

Claude Code v2.1.307 through v2.1.311 are the only versions with this event, and sessions that fetch feature flags stop sending it at their next refresh. For v2.1.312 onward, Aiko reads refused calls from `tool_decision` events.